**Two output features that block a zero-output cache warm-up**

Reasoning before an answer and a reply in a defined structure both have to be generated, which is impossible when a Claude Messages API request allows no output tokens. A data extraction service that keeps its structured output setting on the call that pre-warms the prompt cache therefore gets an `invalid_request_error`, and so does an agent that keeps extended thinking on. The settings to look for in a `max_tokens: 0` request are `output_config.format` for structured outputs and `thinking.type: "enabled"` for extended thinking. Either one alone triggers the rejection.